# Code review: extension negotiation for MCP Events

A pull request adds MCP Events, the Beta extension for subscribing to upstream events, to a team's MCP server and client. The server returns this from `server/discover`:

```jsonc
{
  "result": {
    "capabilities": {
      "extensions": {
        "io.modelcontextprotocol/events": {
          "listChanged": true,
        },
      },
    },
  },
}
```

The client sends this with its requests:

```jsonc
{
  "params": {
    "_meta": {
      "io.modelcontextprotocol/clientCapabilities": {
        "extensions": {
          "io.modelcontextprotocol/events": {},
        },
      },
    },
  },
}
```

**Comment 1, approved.** Both sides opt in explicitly, as the extension requires, using standard MCP extension negotiation. Confirm that both run protocol revision `2026-07-28` or later, because Events needs it.

**Comment 2, question.** `listChanged` is meant for a server that sends `notifications/events/list_changed`. Does this one send it? Set the flag if it does.

**Comment 3, blocking.** The description says that the client calls `events/list` on every server it connects to. Its own declaration is not enough for that. A server that has not advertised the extension should receive no `events/*` request at all.

**Comment 4, blocking.** The description also plans to rename a payload field of an existing event type later. That is a breaking change, so it has to be published under a new event name. An existing schema should evolve by addition only.

**Comment 5, reminder.** Every event type returned by `events/list` needs its `inputSchema`, its `payloadSchema` and its supported `delivery` modes.

For reference, the specification is in the modelcontextprotocol/ext-events repository and the rationale is in SEP-3415.